In a large repository with several instruction files, Jonas suspects that one rule never reaches Claude Code's context. He has been adding odd marker sentences to the files to see whether they affect replies, which proves little.

The `InstructionsLoaded` hook event answers the question directly. Hooks are handlers that Claude Code runs automatically at specific points in its lifecycle. This event fires when a CLAUDE.md file or a `.claude/rules/*.md` file is loaded into context. It fires at session start, and it fires again when files are lazily loaded later in a session.

Jonas attaches a command hook that appends the JSON arriving on stdin to a log. He should read that log across the whole session, not just after launch, because a file missing at the start may be loaded lazily later and trigger the event then.